The co-owner of a bike repair shop is about to send month-end figures to his lender. One payment processor couldn't be read, and he is tempted to delete the line admitting it so that the report looks tidier.

According to the month-end-prep skill in Anthropic's Small Business plugin, that line works in his favor. The close packet, the month-end document forwarded to accountants and lenders, has to say what it was built from and what wasn't available. Its "Not available" line protects the owner. In the skill's words: "A close packet that silently omits a processor is worse than one that says it did."

The skill's example shows how the omission is declared:

```
Not available: Stripe — auth expired Jul 24. Stripe activity is not included
in this close.
```

With such a line kept in, his lender can see which processor is missing, why, and that its activity is excluded.